Writing a provisioning tool for a real-estate listings platform, a developer needs to know which values to save after announcing a Google Cloud Storage bucket to Anthropic.

The Admin API request registers the bucket for customer-owned storage in Enterprise Frontier Safeguards (beta), which holds a workspace's Sealed Safety Data in your own cloud account. It returns an External Storage, Anthropic's record of the bucket:

```json
{
  "type": "external_storage",
  "id": "estrg_01SDCCSbTxrXDpWc1phhtcfK",
  "display_name": "Claude retention",
  "user_profile_id": null,
  "provider_config": {
    "type": "gcp",
    "project_number": "123456789012",
    "bucket_name": "acme-claude-retention",
    "region": "us-east5"
  },
  "status": {
    "type": "pending_configuration"
  },
  "setup_template_version": null,
  "created_at": "2026-10-08T17:00:00Z",
  "updated_at": "2026-10-08T17:00:00Z"
}
```

Save `id`, because later steps such as activation use it. The status is nested: `status.type` reads `pending_configuration` after registering. In this example `user_profile_id` and `setup_template_version` are null, so the tool's parser should accept null for both.